**Which dimensions can Claude's usage analytics endpoint be sliced by, and how do I switch between a trend and a total?**

`GET /v1/organizations/analytics/usage`, part of the Usage and Cost Analytics API, takes `group_by[]`, whose dimensions include `model`, `api_key_id`, `workspace_id`, `service_tier` and `context_window`. The time axis is controlled separately by `time_bucket_width`:

```
# daily rows for each model
GET /v1/organizations/analytics/usage?group_by[]=model&time_bucket_width=1d

# a single row for each model across the range
GET /v1/organizations/analytics/usage?group_by[]=model
```

Both requests also take `starting_at` and `ending_at` on UTC midnights, plus `limit=1000`. For a Claude Enterprise organization, the key, workspace and service tier splits aren't available.